**Annotated Python: a small runner for a Claude app eval**

The runner is the part of an eval that passes each input to a Claude-powered application and records the result. In this sketch, `myapp.answer_question` stands for the application's own entry point, assumed to return a dictionary with the output and its measurements.

```python
from myapp import answer_question  # the function production calls

REQUIRED = ("usage", "cost_usd", "latency_s")

def run_case(case, rows):
    result = answer_question(case["input"])
    for field in REQUIRED:
        if not result.get(field):  # missing, empty, or zero
            raise ValueError(f"bad or missing {field} on a successful case")
    rows.append(result)
```

**The import.** The runner goes through the real entry point and contains no Claude API call of its own. A call reconstructed in the eval script would quietly depart from production, and the eval would end up scoring the wrong thing.

**The raise.** A successful case that lacks a required field stops the run. Because the check precedes `rows.append`, the incomplete row is never written.

**The zero test.** `not result.get(field)` also rejects a zero or an empty value, which suits these three columns. A zero where zero should be impossible signals a runner bug and is not a finding. Look for a mismatched field name, a lookup that failed without complaint, or a default that hid an exception. This is why the code supplies no fallback of `0`.

**Before executing it.** Every call to `answer_question` is a paid call, including those in a tiny pilot. Resolve open design questions, such as the grading rubric, and get explicit approval from the eval's owner before running the first case.